**Ran `ant profile activate staging`, but my shell still uses the production profile. What's overriding it?**

Check whether `ANTHROPIC_PROFILE` is set, because it outranks what that command changes. The active Anthropic profile name resolves in this order:

1. The `ANTHROPIC_PROFILE` environment variable.
2. The name stored in `<config_dir>/active_config`.
3. The literal name `default`.

`ant profile activate <name>` only writes the one-line `active_config` file, which is second in line. If your shell exports `ANTHROPIC_PROFILE=production`, unset the variable so the file takes effect. A later sign-in can also rewrite the file: `ant auth login` writes `active_config` when it names a profile or when the file doesn't exist yet.